The App Privilege Token (OBF) is one of three authorization options that the Zoom plugin's Meeting SDK Linux reference, in the anthropics/knowledge-work-plugins repository, gives for apps joining Zoom meetings outside their account. Of the three, it is the one the reference labels "Recommended for bots". The other two are the ZAK Token (Zoom Access Key) and the On Behalf Token. Authorization of such apps is required beginning March 2, 2026, according to the same reference.